A freelance bookkeeper named Tomás looks after several small clients, each on different software, and wants to know what overdue-invoice information he can expect from each system before he starts sending reminders.

The reference notes of the invoice-chase skill, part of Anthropic's Small Business plugin, describe what each system contributes. NetSuite provides accounts-receivable (AR) aging, a view of unpaid invoices by how long they have been outstanding, via reports and SuiteQL. QuickBooks provides an AR aging report with invoice dates, due dates and days outstanding. Xero provides aged receivables by contact through `get_aged_receivables`, with invoice detail.

Two payment processors add to this. PayPal supplies invoices and settlement timing. Stripe supplies overdue invoices and failed subscription charges, and the skill tells Claude to pull from Stripe whenever it is connected.